# Worked example: budgeting cache breakpoints on a message thread

An agent uses message threads, the Claude Messages API beta (header `message-threads-2026-08-12`) in which a create request stores the conversation and each continue request sends only new messages. Threads cache nothing on their own, so the developer sets prompt caching breakpoints with `cache_control`.

**The plan.** The create request marks one breakpoint in `tools` and one in `system`. To cache each turn, every request also sends a top-level `cache_control`. That field is fixed for the thread, and the API places it on the last cacheable block of that request's `messages`.

**The count.** A request that has `thread` may carry 4 breakpoints at most. Continue requests omit `system` and `tools`, yet the breakpoints set there at creation are counted again each time.

| Breakpoint on a continue request | Running total |
| --- | --- |
| `tools`, from the create request | 1 |
| `system`, from the create request | 2 |
| Top-level `cache_control` | 3 |
| One marked message block | 4 |
| A second marked message block | 5, rejected |

The fifth breakpoint gets a 400 `thread_unsupported_request`.

**The first turns.** A short opening exchange may cache nothing. Caching starts when the full conversation, measured together with `system` and `tools`, reaches the minimum cacheable length. The size of one continue request is not the measure.

**The replay.** A breakpoint that has been sent can be neither moved nor removed within the thread. Suppose the thread expires, and the agent replays by sending its own copy of the conversation in a new create request. If the developer marked message blocks by hand, the replay strips `cache_control` from the earlier messages and keeps one breakpoint on the last block.